# Questions about secrets and untrusted text in relayed Claude Code permission prompts

A two-way Claude Code channel, which is a local MCP server in research preview, can relay tool-approval prompts to a chat app. Each prompt includes `description`, a summary of the call, and `input_preview`, the tool's arguments.

**Does an API key in a tool call reach the channel server?**
On Claude Code v2.1.234 or later, a recognizable provider credential token, such as an API key or a personal access token, is swapped for `[REDACTED]` in both fields.

**Are all secrets caught?**
No. Claude Code leaves a secret unmasked if it has no recognizable prefix or if it spans whitespace, as a private-key block does. Both reach the server as they are.

**Could `[REDACTED]` conceal what is being approved?**
It can't hide the command, file path, or destination, because Claude Code never masks a span that contains shell syntax, path characters, or URL characters.

**Why does a key in the preview look different from the real input?**
Masking on v2.1.234 or later applies to key names inside `input_preview` as well as to values, so the name shown may not match the input.

**What about text crafted to display misleadingly?**
Since v2.1.211, Claude Code neutralizes direction-override characters, invisible characters, and quote and angle-bracket lookalikes in both fields before relaying them, and it folds each whitespace run into a single space.

**Who sees what remains unmasked?**
Masking has no effect on the recipients. The fields go only to servers you opted in with `--channels` or the development flag.

**Can a server trust the fields, then?**
Only when its builder controls the client fleet. Otherwise both `description` and `input_preview` should be treated as untrusted.